**Lecture notes: two kinds of ceiling and the tier that holds them**

*Topic: why and how the Claude API restricts usage.*

**1. Purpose.** Start with the reason for having limits at all. The Claude API gives two: preventing misuse and managing capacity. To those ends it enforces two kinds of limit, spend limits and rate limits. Both are enforced by the API itself, so neither is merely a suggestion to the developer.

**2. Two units, two clocks.** Students tend to merge the two limits, so separate them by asking what is counted and over what period.

| Limit | What is counted | Period |
| --- | --- | --- |
| Spend limit | Cost of API usage | One month |
| Rate limits | Requests, and tokens | One minute |

An application that sends a short, intense burst of messages puts pressure on the second row. One that sends moderate traffic for weeks builds up toward the first.

**3. The container.** These ceilings are organized into usage tiers. A tier is a package: it brings a maximum monthly cost together with maximums for requests and tokens per minute. Saying that an organization is "on a tier" therefore says something about both rows of the table.

**4. The mechanism.** For rate limiting, the Claude API relies on the token bucket algorithm. Remember the name, and attach it to the per-minute row.

**Review prompt.** In one sentence each, state why the Claude API has limits, what a usage tier contains, and which algorithm it uses for rate limiting.